**Q: I already generate my frames into a Python list. I assume slack-gif-creator's builder can take the whole list at once instead of one frame per call?**

It can. In Anthropic's slack-gif-creator skill, from the anthropics/skills repository, the `GIFBuilder` class in `core.gif_builder` assembles frames and optimizes them for Slack. Its `add_frames(frames)` method takes a list of frames, while `add_frame(frame)` adds a single PIL Image.

Once the frames are in, `save()` writes the file. The skill shows it accepting `num_colors`, `optimize_for_emoji` and `remove_duplicates`:

```python
builder = GIFBuilder(width=128, height=128, fps=10)
builder.add_frame(frame)  # Add PIL Image
builder.add_frames(frames)  # Add list of frames
builder.save('out.gif', num_colors=48, optimize_for_emoji=True, remove_duplicates=True)
```